**We run a Claude agent in a fresh session every night and want tonight's notes available tomorrow. What should we set up, and at what point?**

Set up a memory store, and attach it when you create each session. In Claude Managed Agents (beta), a memory store is persistent memory scoped to the workspace that survives across sessions. Each nightly session lists the store in `resources[]`:

```json
{
  "resources": [
    {"type": "memory_store", "memory_store_id": "<your store ID>"}
  ]
}
```

Timing is strict: a store can be attached only at session creation and cannot be added afterwards, so it must exist before the job creates its session. An archived store can't be attached to new sessions. Session calls use the beta header `managed-agents-2026-04-01`, while calls to the memory store endpoints use `agent-memory-2026-07-22`.